A mobile developer is halfway through typing a request in Claude Code when he decides to include a slash command. He remembers only part of its name, and the skill he wants came from a plugin. His habit has been to clear the prompt, look the name up, and retype everything.

Claude Code 2.1.265, released September 8, 2026, improved slash commands typed in the middle of a prompt. Matches began to appear in a list instead of as a single suggestion, and outside fullscreen mode the Tab key opens that list. The release also made a plugin skill findable by its bare name. He can keep his half-written prompt, type a slash and the skill's own name, press Tab if he is not in fullscreen, and choose from the matches.